**`first_id` and `last_id` as pagination cursors**

`last_id` and `first_id` are fields in the Claude API's List Message Batches response (`GET /v1/messages/batches`). `last_id` is the last ID in the `data` list, and it can be passed as the `after_id` query parameter to get the next page. `first_id` is the first ID in `data`, and it can be passed as `before_id` to get the previous page. Each field is a string or null. Here the shell variable `$LAST_ID` holds the `last_id` from an earlier response:

```bash
curl "https://api.anthropic.com/v1/messages/batches?after_id=$LAST_ID" \
    -H 'anthropic-version: 2026-10-21' \
    -H "Authorization: Bearer $ANTHROPIC_API_KEY"
```